**Can I add a version or author field to the top of my SKILL.md? And is there a required writing style?**

The skill-creator skill in Anthropic's financial-services repository says not to add such fields. Its guidelines call for YAML frontmatter, the metadata block at the top of SKILL.md, with just two fields: `name`, which is the skill name, and `description`. It states plainly, "Do not include any other fields in YAML frontmatter." On style, its writing guideline for SKILL.md is to always use imperative/infinitive form. Both rules come up in Step 4 of skill-creator's process, when SKILL.md is updated.